**Which tools should I hook up to Claude Cowork so it can check our UI pull requests against the design system?**

Add a connector for each tool that you want Claude to use. You control the permissions and access. For a design drift review, which flags where UI departs from the design system, three connectors are relevant:

- **GitHub** lets Claude read open PRs that touch UI and post the drift report as a review comment.
- **Figma** lets Claude use your published library as the source of truth for tokens and components.
- **Slack** is optional. It lets Claude post the daily drift summary to the design-system channel for triage.